**Our team keeps arguing over whether to build an agent on Claude or wire up a fixed series of steps. Is there a lesson somewhere that compares the two and shows the common patterns?**

Claude Academy's course "Building with the Claude API" has a module for this, called "Agents and workflows". One of its lessons, "Workflows vs agents", takes up that comparison. Three workflow patterns get a lesson apiece: parallelization workflows, chaining workflows and routing workflows. The module also includes lessons on agents and tools and on environment inspection. It is the last topic module in the course, so after its quiz on agents and workflows you reach the Final Assessment.